An open-source maintainer publishes a chat starter kit, first written for a board-game café's rules helper. She is adding a switch that lets long conversations summarize themselves, and she wants the README to state the switch's data handling terms accurately.

The switch enables threshold compaction, a beta feature of the Claude Messages API on select models. With a `compact_20260112` edit in `context_management.edits` and the beta header `compact-2026-01-12`, the API summarizes older context when input tokens reach a threshold.

One line of the README concerns HIPAA. For threshold compaction, the applicable endpoint is `/v1/messages` with `context_management`, and its HIPAA status is "Not eligible". Any workload that needs HIPAA eligibility cannot count on this feature. Zero data retention has its own status, which is eligible, with restrictions on Covered Models.